**A schema fix that changes a tool while conversations are still open**

Suppose a migration from Claude Sonnet 5.5 or Claude Haiku 5.5 to Claude Sonnet 5.6 calls for removing nonstandard keywords from a strict tool's schema. That edit changes the tools, so it belongs in new conversations, and the same goes for a system prompt edit. A broader requirement holds for every starting model: earlier turns, the system prompt, and the tools stay unchanged whenever the application passes thinking blocks back to Claude Sonnet 5.6.